# Design note: "stop" and "answer" are separate duties

**Context.** An agent built on the beta browser toolset in Anthropic's Python or TypeScript SDK runs its own loop instead of the tool runner. A single Claude response can contain several browser calls, and any of them can fail.

**Requirement.** The browser use tool requires the loop to stop at the first failed call in a turn. Stopping applies to execution only. The calls after the failure do not run, yet each one still receives a `tool_result`. A bare `break` out of the call loop meets the first duty and misses the second.

**Detecting failure.** The block that the driver returns for a call reports failure in `is_error`. Python reads it with `failed = bool(result.get("is_error"))`, and TypeScript with `failed = result.is_error === true`. The flag belongs to one turn, so it starts as false each time a new set of calls begins.

**Answering a skipped call.** Three things are mandatory in the answer: `is_error`, the `toolset_name` taken from the call, and one exact sentence. The tool runner sends the identical answer.

```python
results = []
failed = False
for call in calls:
    if failed:
        results.append(
            {
                "type": "tool_result",
                "tool_use_id": call.id,
                "toolset_name": call.toolset_name,
                "content": "Not executed: an earlier action in this turn failed.",
                "is_error": True,
            }
        )
        continue
    result = browser.tool_result(call)
    failed = bool(result.get("is_error"))
    results.append(result)
```

In this code, `browser` is the driver (a subclass of `BetaAbstractBrowserToolset20260801`), and `calls` holds the turn's `tool_use` blocks for it.

**Decision.** Use `continue` rather than `break`, and do not reword the sentence. The failed call keeps the error result that `tool_result` returned for it. Only the calls after it get the fixed text.